**Is background compaction generally available on our clouds yet?**

*We deploy on Google Cloud and Microsoft Foundry.*

Not yet. Background compaction (summarizing while the conversation continues) is in beta, behind the header `compact-2026-09-04`, on the Claude API, Amazon Bedrock, Claude Platform on AWS, Claude Models on Google Cloud (Google managed) and Microsoft Foundry. Bedrock's `bedrock-runtime` offers it through the InvokeModel API, with the beta sent in the request body.

Supported models:

- Claude Fable 5.2, 5.1, 5
- Claude Mythos 5.2, 5.1, 5, Mythos Preview
- Claude Opus 5.6, 5.5, 5, 4.8, 4.7, 4.6
- Claude Sonnet 5.6, 5.5, 5, 4.6
- Claude Haiku 5.5

The Claude API covers all of them, but platform lists differ: `bedrock-runtime` excludes Mythos 5 and Mythos Preview, for example. Confirm your model on each cloud.